**What the `cma-sandboxes` egress controls leave open**

The egress controls of `cma-sandboxes`, the Helm chart for self-hosted Claude Managed Agents (beta) sandboxes on Kubernetes, have gaps to plan around. One is specific to `fqdnGke`, the host-allowlist mode for Google Kubernetes Engine (GKE) with Dataplane V2: DNS lookups can still carry data out of a sandbox. Another holds on every cluster: ports that the cluster's own nodes listen on fall outside the network policies.